A scoped task stored in Jira or Confluence can be retrieved and understood by a coding agent that then writes or refactors the code before compiling, reviewing and testing it. That agent, which carries out complicated commands for developers, is Bito Wingman. Claude 3.7 Sonnet was the model that Anthropic's Bito case study named as the source of Wingman's advanced reasoning capabilities.